**Why a teammate's helper agents stay in the foreground**

Background work started by a teammate can't continue beyond the life of the lead's process. For that reason, in Claude Code agent teams (experimental), subagents spawned by a teammate in in-process mode, the default mode, are foreground only. Asking for the background doesn't help: `run_in_background: true` from a teammate produces an error or quietly runs in the foreground, and spawning a subagent defined with `background: true` yields an error. The main conversation is unaffected, and its subagents, the helper agents that work within a session, keep to the background default.